**Q: How do I narrow plugin usage to one team across two products? I can't tell whether multiple filters are AND or OR.**

Both, depending on the dimension. On the Claude API's Get Plugin Usage endpoint, each `filter[]` entry has the form `dimension:value`. Repeating a dimension means OR, and different dimensions combine with AND:

```
GET /v1/organizations/analytics/plugins?date=2026-03-02&filter[]=rbac_group_id:{id}&filter[]=product:claude_code&filter[]=product:cowork
```

This returns usage for that RBAC (role-based access control) group in either Claude Code or Cowork. The supported dimensions are `plugin_name`, `product`, `rbac_group_id` and `user_id`; an unsupported dimension returns 400. A request can carry at most 100 `filter[]` entries.